**A checklist line for a multi-model config review**

*I'm drafting release checks for a service that switches among Claude models. For which ones should reviewers flag sampling fields, given that we want watermarked output?*

Flag them for six models:

- Claude Opus 4.6, Claude Opus 4.5, and Claude Opus 3 (model access on request)
- Claude Sonnet 4.6 and Claude Sonnet 4.5
- Claude Haiku 4.5

Anthropic's text watermark is a marking carried by text that supported Claude models generate. When output from one of these six must carry it, the Claude API request should leave out the sampling parameters `temperature`, `top_p`, and `top_k`. A non-default value for any one of them means the output might not be watermarked, so have reviewers look for all three names.